**Q: My role on Claude Platform on AWS has `CreateSession`. Isn't that enough to send events into the Managed Agents session I just created?**

It isn't. `CreateSession` maps to `POST /v1/sessions`, while posting to `POST /v1/sessions/{id}/events` requires the IAM action `UpdateSession` in the `aws-external-anthropic` namespace.

You will want `UpdateSession` for other changes inside a session as well. It authorizes `POST /v1/sessions/{id}/resources`, both `POST` and `DELETE` on `/v1/sessions/{id}/resources/{id}`, and thread archiving through `POST /v1/sessions/{id}/threads/{id}/archive`. Note that removing a resource and archiving a thread fall under `UpdateSession` too, although their verbs suggest `DeleteSession` or `ArchiveSession`. CloudTrail records each of these calls as a Data event.